Program requirements set specific time limits for a company that confirmed them when it accepted the terms of Enterprise Frontier Safeguards (beta). Such a company responds to Anthropic's alerts within 48 hours and reports back within 7 days. One further duty depends on how the company applied: if it applied in the Verification Portal, its security contact also has to be reachable 24/7 for these alerts.